Ask where a capability lives, and the right kind of tool in Claude Managed Agents (beta) follows. Running a shell command or reading a sandbox file is something Claude can do autonomously during a session, using the built-in tools. A weather lookup that your own application performs, handing the result back for Claude to continue with, is a custom, user-defined tool. Tools that an MCP server offers take a third path and reach the agent through the MCP connector.